# How to move an Amazon S3 customer-owned storage bucket to a different KMS key

These steps apply to Enterprise Frontier Safeguards (beta) on Claude Platform when you manage customer-owned storage through the Admin API, the bucket is in Amazon S3, and you created the IAM roles with your own tooling. External Storage is the registration of your bucket with Anthropic.

Editing the bucket's default encryption alone isn't enough. If the key changes after activation and no workspace uses the bucket yet, the attach request is refused, since attaching makes Anthropic check the bucket again. Work through the following in order.

1. **Delete the External Storage** for this bucket.
2. **Give the roles access to the new key.** All of them need it except `media-erasure`. The write conditions of the `transcripts` and `review` roles name the key, so cover those places too.
3. **Edit the new key's policy** so that Amazon S3 may call `kms:GenerateDataKey`. The key policy in your setup file has this permission, and S3 Inventory needs it to deliver its daily reports.
4. **Point the bucket's default encryption at the new key**, identifying the key by its key ARN. The new key has to satisfy the same requirements as a bucket key you create with your own tooling during the original setup.
5. **Register the bucket again, then activate it.**

If a check fails at step 5, the activate request returns a 400 error with `error.details.error_code` set to `storage_verification_failed`. Each object in `error.details.failed_checks` has `check`, `role`, and `message`. Fix the listed problems and call activate again.